`unset ANTHROPIC_API_KEY ANTHROPIC_AUTH_TOKEN` belongs in the setup of a workload that uses an `org:admin` Workload Identity Federation rule on Claude Platform, since both variables take precedence over federation. The remaining variables point an Anthropic SDK client, constructed with no arguments, at the rule and its target service account. `ANTHROPIC_IDENTITY_TOKEN` can replace the file variable. Add `ANTHROPIC_WORKSPACE_ID` only if the rule is enabled for all workspaces or more than one.

```bash
export ANTHROPIC_FEDERATION_RULE_ID=fdrl_...
export ANTHROPIC_ORGANIZATION_ID=00000000-0000-0000-0000-000000000000
export ANTHROPIC_SERVICE_ACCOUNT_ID=svac_...
export ANTHROPIC_IDENTITY_TOKEN_FILE=/path/to/jwt
unset ANTHROPIC_API_KEY ANTHROPIC_AUTH_TOKEN
```